Attachment kinds `html` and `pdf` each have their own display in the full report viewer for `/claude-api hillclimb` evals of Claude apps. An `html` attachment is loaded into an iframe that is sandboxed and scrollable. A `pdf` attachment opens in the browser's native viewer. Both come with a Hide/Show toggle. The lite report, by contrast, does not render either kind.